**stub plugin: sales tax tools**

stub, the accounting plugin in the Claude marketplace, lists four tools with sales tax in their names:

```
add_document_item_salestax
add_entity_salestax
add_entity_salestaxes
add_salestax_to_entities
```

All four start with the verb `add`. One name refers to a document item, while the other three refer to an entity or entities. Two of the names differ only in their ending, the singular `add_entity_salestax` and the plural `add_entity_salestaxes`, and stub's listing shows them as separate tools.